**Continue without a limit is absent until a Linked billing app is live**

**Continue without a limit** is not offered on the approval page while a Linked billing app is in testing, in review, or not approved. In those states a monthly spend cap is mandatory and can be no higher than $50 USD, and the amount field opens at $50 USD. Removing the cap in the Claude Console is not possible either. Linked billing is part of Claude Platform OAuth, in beta.